Anthropic, which operates Claude Platform on AWS, manages its rate limits directly and does not use AWS quota systems for them. Increases are therefore requested from Anthropic. A user signed in to the Claude Console with the Admin role clicks **Request higher limits** at `platform.claude.com/spending/rate-limits`. That form isn't usable by an organization with HIPAA readiness enabled, a Zero Data Retention (ZDR) arrangement, or customer-managed encryption keys (CMEK) turned on. Contacting the Anthropic account representative or Anthropic support is open to every organization.